Log volume is what first catches the eye of a candle maker's only developer. Every time Claude asks the wax-inventory server a question, one more warning appears, and he starts drafting a firewall rule to stop it.

The warning is `connection from a non-loopback address`, written by the proxy of a Claude Enterprise MCP tunnel that runs on Docker Compose. On that kind of install, the proxy logs it for each request. What decides whether it is normal is the `peer_addr` field in the log line. When `peer_addr` is the address of the `tunnel-client` container, the warning is expected, so he should compare the two addresses before changing anything.

Helm installs are different: there the same message means that something other than the pod's tunnel client connected to the proxy.